**From "sort out this report" to a prompt that works**

A vague request leaves a desktop agent to guess. Spell the job out: open the file, change the heading, save under a new name. If the same job will run again, attach example screenshots and tool calls showing it done successfully. If you already know which tasks are coming, or one set of problems shows up run after run, place explicit tips for them in the system prompt. All of this is prompting guidance for the computer use tool on the Claude API, with models such as Claude Opus 5.5.